**Q: Claude just made me a page I really like. With the WeInc connector, do I have to download the files and find a web host before anyone can see it?**

No. With the WeInc connector added to Claude, you say "put this page online" and WeInc hosts that exact page as a real website. There are no files to download and no hosting to set up. The page that goes online is the one Claude made in your chat. It gets its own web address, and it comes with a contact form whose messages reach you, the site's owner.